**Adding a missing scope to a Zoom app**

Users must re-authorize a Zoom app after a developer adds a missing scope to it. The scope itself, such as `chat_message:write`, is added on the Scopes page, reached through Zoom Marketplace → Your App → Scopes. This sequence is what the Zoom plugin's Team Chat troubleshooting guide, kept in the anthropics/knowledge-work-plugins GitHub repository, prescribes when the app's configuration lacks a scope it needs. The error that signals this situation is "Scope not authorized".